Every month a furniture restorer pays for an ad meant to get his name known. Nothing on it records whether anyone enquired, and he asks whether it is good or bad.

The ad-manager skill in Anthropic's Small Business plugin has a status for this case. Its diagnostics reference lists "No verdict" beside Working, Watch and Problem, and applies it when there is no conversion tracking or when the data is below the minimum volume. The reference insists: "**No verdict is a real status.** Use it. It is far better than a confident judgment on nothing."

Its worked example includes a close match. Okonkwo Mechanical's Brand Awareness campaign spent $400 for 0 leads, but it had no conversion event, so it was marked "No verdict — it was never set up to be measured." The restorer's ad gets the same status, since no tracking exists to base a rating on.